`categories`, the field of Claude's moderation JSON that lists the violated categories, is read in two ways by Anthropic's Python examples for the Claude API. In both, `assessment` is the parsed JSON reply. The graded function `assess_risk_level` indexes the key directly. The binary function `moderate_message` looks it up with `.get` and an empty-list default, and does so only when `contains_violation` is true.

```python
# assess_risk_level
violated_categories = assessment["categories"]

# moderate_message
contains_violation = assessment["violation"]
violated_categories = assessment.get("categories", []) if contains_violation else []
```